**Question:** I'm a contractor building a Claude plugin for a client. Could I submit it to the directory from my own account to save time, and let them submit the same repo from their company account afterward?

**Answer:** That order would block your client. A listing in Anthropic's directory belongs to the organization it's submitted from. For a plugin bundle, which is a plugin folder submitted from a GitHub repository, the first organization to submit a given repository folder holds the listing. The developer portal then refuses a second organization's submission of the same folder. Decide who should own the listing long term and submit from that organization. If that's your client and they're on a Team or Enterprise plan, one of their Owners can submit.